A dashboard that Farah built for her agency's operations team throws a type error whenever it compares a Claude spending cap with another number. She had assumed the cap would arrive as a numeric value.

The example response of the Claude API's beta Get Spend Limit endpoint (`GET /v1/organizations/spend_limits/{spend_limit_id}`) shows why. A spend limit, meaning a cap on metered spend for one scope and period, carries its `amount` there as a string:

```json
{
  "amount": "50000",
  "currency": "USD",
  "is_enabled": true,
  "period": "daily"
}
```

This excerpt also shows `currency` and `period` as strings, while `is_enabled` is a boolean. Farah's code has to parse `amount` before doing arithmetic, and it can use `is_enabled` directly in a condition.